The administrator of a publishing company's Claude Enterprise organization hears from editors that synced plugins are blocked in Cowork. She is puzzled, because she has no memory of anyone turning off a setting with "plugins" in its name. She does recall that Skills was turned off some time ago.

That earlier decision is the cause. The switch now called "Plugins and skills" was called "Skills" before. Since November 30, 2026, Enterprise organizations with "Plugins and skills" off have synced plugins blocked in Cowork and in the Code tab in Claude Desktop, as they already were in chat. Because it is the same switch under a new name, Anthropic's changelog notes that the block covers organizations that turned Skills off earlier, and her company is one of them.